Beta headers serve as Claude Platform's access path for features that the standard API does not include yet. They cover two kinds of things: experimental features and new model capabilities. Claude Managed Agents shows the pattern. Its cloud sandboxes, the isolated containers in which agent sessions run, are in beta on every model and list `managed-agents-2026-04-01` as their required beta header.